**Decision Guide: Off the Shelf or Custom, as Blank Metal Approaches It**

This guide sets out how Blank Metal, an AI-native engineering firm, thinks about adopting Claude. It follows what Elli Rader, the firm's Chief Revenue Officer, said in a Claude customer Q&A, so the positions are Rader's.

**Does Claude already provide it?** Blank Metal watches closely what comes off the shelf from Claude. Where that covers the need, the firm aims to help a client use it effectively, so that the client does not have to build and maintain much on its own.

**Is off the shelf not enough?** The firm also digs into what calls for deep customization. In those cases its goal is to help the client build tools and products that are, in Rader's words, "hyper-specific to their unique needs."

**What has changed lately?** Claude updates were arriving almost weekly, according to Rader. The Blank Metal team constantly learns what is new, folds it into its training and its builds, and tests almost all of it on Shippy, its internal platform.

**Is the team just getting started with Claude Cowork?** Cowork gives Claude access to local files and lets it complete tasks autonomously, bringing agentic capabilities to non-technical knowledge work. Asked for the one thing to tell another team starting out, Rader said to begin with the Cowork training. Rader added that teams should get the opportunity and the support to build their own things, because doing so unlocks creativity that ultimately drives better use cases.